Employees moving to unified Claude, where chat and Cowork become one experience, get information at set moments. A few days ahead of their group's access, they receive an announcement that links to a "What's changing for you" page and to an FAQ, and the FAQ is also reachable from the intranet. During their first week with access, a quick-start gives them things to try. These four employee-facing pieces come from the Claude Enterprise end-user rollout kit on Claude Academy.